**Glossary: Claude API Java SDK terms outside the two message packages**

Most request and response classes in the Claude API Java SDK belong to `com.anthropic.models.messages` or its beta counterpart, `com.anthropic.models.beta.messages`. The entries below cover names that are found elsewhere, along with two terms about what the SDK supports.

**Agent SDK.** Not yet available for Java. The Java SDK covers the Claude API itself.

**Annotated classes.** A style of tool use that the Java SDK supports. Its status is beta.

**`AnthropicClient`, `AnthropicOkHttpClient`.** The SDK's client types. Look for them under the prefixes `com.anthropic.client` / `com.anthropic.client.okhttp`, not under `com.anthropic.models`.

**Batch API types.** `BatchCreateParams`, `BatchResultsParams`, `MessageBatch` and `MessageBatchIndividualResponse`. All four come from `com.anthropic.models.messages.batches`, which is nested beneath the non-beta messages package and is imported in its own right.

**Core types.** `JsonValue`, `JsonField` and `JsonSchemaLocalValidation`, imported directly from `com.anthropic.core`.

**`StreamResponse`.** Grouped with the core types but located one package further down. Its fully qualified name is `com.anthropic.core.http.StreamResponse`.

**Typed exceptions.** Exception classes collected in `com.anthropic.errors`. Three examples are `AnthropicServiceException`, `RateLimitException` and `NotFoundException`; the package holds others as well.

One import for each group:

```java
import com.anthropic.client.*;
import com.anthropic.client.okhttp.*;
import com.anthropic.models.messages.batches.MessageBatch;
import com.anthropic.core.JsonField;
import com.anthropic.core.http.StreamResponse;
import com.anthropic.errors.NotFoundException;
```